After her finance bot grants a colleague more Claude spending room, Hana makes a second call to look up the cap that was saved so she can record it in a ledger. That lookup is unnecessary. In the Claude Enterprise Admin API (public beta, Enterprise plans with usage credits enabled), the response to `POST /v1/organizations/spend_limit_increase_requests/{spend_limit_increase_request_id}/approve` is the `spend_limit_increase_request` object with `status: "approved"`, and it has an additional `spend_limit` field containing the per-user limit that was written:

```json
"spend_limit": {
  "type": "spend_limit",
  "id": "spl_01RsTuVwXyZaBcDeFgHiJk",
  "created_at": "2026-05-11T10:05:02Z",
  "updated_at": "2026-05-11T10:05:02Z",
  "scope": { "type": "user", "user_id": "user_01AbCdEfGh" },
  "amount": "75000",
  "currency": "USD",
  "period": "monthly"
}
```

Hana can copy the `spl_` ID, the user `scope`, `amount`, `currency` and `period` straight from that one response into her ledger.